**Questions and answers: how Claude Code guards its own configuration and code**

Claude Code gives special handling to protected paths: each permission mode has its own rule for writes to them, such as a prompt in `default` or a denial in `dontAsk`.

*Is my organization's configuration covered?*
Yes. `remote-settings.json`, the stored copy of your organization's server-managed settings, is protected, together with the signature, sync, and consent files that Claude Code keeps with it. They live in `~/.claude` or in the directory `CLAUDE_CONFIG_DIR` points to.

*What about a file I pass on the command line?*
A file passed to `--settings`, `--mcp-config`, or `--agents` when you started the session is protected. So is a directory loaded with `--plugin-dir`, since Claude Code reloads and runs a mod's code from it whenever a file changes.

*Where do mods that Claude writes go?*
Claude saves them in `~/.claude/dev-mods/`, or in `dev-mods/` under the `CLAUDE_CONFIG_DIR` directory, and that location is protected.

*My settings file is a symbolic link. Is its target exposed?*
No. The file that a user, project, or local settings file links to is protected. In modes that route protected-path writes to the classifier (the model that reviews actions in `auto` mode), a write to the target prompts you instead, even if an allow rule matches. One exception applies: when the target's own path is also a settings file path, such as `.claude/settings.json` in another folder, the classifier handles the write as usual.

*Can writes to settings files be refused whatever the mode?*
While `permissions.blockWritesOutsideWorkingDirectories` is on, Claude Code refuses `Write`, `Edit`, and `NotebookEdit` writes to settings files in every permission mode.